How much will it cost to have Claude crunch soil-sensor readings for hundreds of farms? An agriculture startup asks this while planning analyses that run scripts and never look anything up online.

The Claude API's code execution tool fits the job. Because these requests include neither `web_search_20260209` (or later) nor `web_fetch_20260209` (or later), the tool is billed by execution time, which is tracked separately from token usage. Execution time has a 5-minute minimum, so the estimate should not be built from the seconds a script takes.

Each organization receives 1,550 free hours per month. Beyond that allowance, usage costs $0.05 USD per hour, per container. A month with 2,000 hours leaves 450 billable hours, or $22.50, in addition to tokens. Requests that include files are billed for execution time even when the tool is not called.